**Q: So anti-drug antibodies against a protein therapeutic come down entirely to the drug's own sequence?**

Sequence is only one of several drivers. The immunogenicity risk assessment consensus of Jawa et al. (Front Immunol 2020) holds that the root cause of anti-drug antibodies is a T-cell-dependent response, whatever sets it off. The drivers it covers are aggregates, host-cell proteins, impurities, immune modulation from target engagement, and the sequence of the drug itself. The thresholds reference of Anthropic's binder-gauntlet skill cites this consensus and names two HLA class II (HLA-II) predictor options: NetMHCIIpan 4.x, from DTU under an academic licence, and the IEDB tools.